Rosa looks after Slack for a company on an Enterprise plan. Teams have begun bringing Claude into their channels, and she wants to know which channels have started using it so that she can offer those teams an introductory session.

Claude in Slack is the product called Claude Tag, and the Claude Code 2.1.340 changelog added something that helps her. A record now appears in the Compliance API when Claude is first added to or used in a Slack channel. The record is available on Enterprise plans, and it comes with Slack IDs.

Rosa's company meets the plan condition, so she reads these records from the Compliance API and works from the Slack IDs in them. The trigger is the first time Claude is added to or used in a channel.